For a long Claude response that will be used only once it is finished, Python code can stream the Messages API request and skip the individual events.

```python
client = anthropic.Anthropic()

with client.messages.stream(
    max_tokens=128000,
    messages=[{"role": "user", "content": "Write a detailed analysis..."}],
    model="claude-opus-5-6",
) as stream:
    message = stream.get_final_message()

for block in message.content:
    if block.type == "text":
        print(block.text)
```

The final loop checks `block.type == "text"` before printing `block.text` from `message.content`. Inside the `with` block, the Anthropic Python SDK produces that complete Message from `claude-opus-5-6` through `stream.get_final_message()`.